**Decision Guide: Matching a Need to a MyChatBot Feature**

MyChatBot, listed in the Claude marketplace, supplies a business with an AI sales agent for its website, Telegram, WhatsApp and Instagram. The listing states that the agent works around the clock answering questions, recommending products, capturing leads and taking orders. The MyChatBot connector is how the business directs that agent from a Claude chat.

**If you do not have an agent or a site widget yet,** look to the connector's setup tools, which include `build_assistant` and `create_website_widget`.

**If customers ask about shipping or returns,** tell Claude your shipping rules and returns policy. Claude writes an FAQ, which becomes the text that the agent quotes from. The connector's knowledge tools include `create_faq_knowledge_base`.

**If customers ask about products,** point the connector at a product feed. It imports the entire catalog, which is indexed, searchable and filterable by the attributes that customers ask about. The connector lists two product tools, `create_product_feed_integration` and `create_products_integration`.

**If you need to contact one person,** the connector can send that customer a message on their channel.

**If you need to contact many people,** launch an outreach campaign to a whole audience. According to MyChatBot's listing, Claude previews exactly who will be reached and waits for your approval before anything sends. The outreach tools are `immediate_outreach_create`, `immediate_outreach_preview_audience` and `immediate_outreach_update_status`.